**Connect workload** is the button that starts the Anthropic half of Workload Identity Federation for GitHub Actions. It sits on the Claude Console's Workload identity page, `platform.claude.com/keys/workload-identity`. After clicking it, choose the **GitHub Actions** tile. A wizard then guides you through three things: registering the federation issuer, creating a service account and creating a federation rule. The wizard creates those resources for you. If you would rather work programmatically, the issuer and rule values you would enter in the wizard can go to the Admin API.